An immunologist has readings from the wells of an assay plate in a nested file and wants a table she can sort well by well.

The simplified plate-reader example in the flattening guide of the instrument-data-to-allotrope skill, from the Bio-Research plugin in Anthropic's knowledge-work-plugins repository, shows the conversion from ASM (hierarchical JSON) to CSV. A well is recorded in ASM like this:

```json
{"well-location": "A1", "absorbance": {"value": 0.125, "unit": "mAU"}}
```

Each well is a measurement, so each becomes one row. The `plate-identifier` field maps to `plate_id` and is repeated on every row, `well-location` maps to `well_position`, and the absorbance object splits into `absorbance` and `absorbance_unit`:

```csv
plate_id,well_position,absorbance,absorbance_unit
ELISA_001,A1,0.125,mAU
ELISA_001,A2,0.892,mAU
ELISA_001,A3,1.456,mAU
```

The three wells in the example's `measurement-document` array produce three rows.